One set of availability terms covers three platforms for agent-written workflows: access through the Managed Agents API, beta status, and all models. A workflow here is a program that an agent in Claude Managed Agents writes to run many agents and merge their results, and the feature is called dynamic workflows. The platforms that share those terms are the Claude API, Claude Platform on AWS, and Claude Models on Google Cloud (Anthropic managed).